A draft headed to a client or counterparty needs a human reviewer, and a litigation filing or audit-critical document needs verification, even when Claude helped prepare it in Word. Proper controls have to be in place before a file holding highly sensitive or privileged data is involved. Legal and financial judgment remains with people, with no condition that lifts that limit. These are the current limitations on recommended use of Claude for Word.